**A first run, a corrupt file, or a failed save**

No saved-results file exists the first time Anthropic's Python orchestration mode example for the Claude API runs, and that is handled the same way as a file that cannot be opened or holds invalid JSON: it counts as empty. A failed save is also survivable. The message "[journal] write failed:" goes to stderr, followed by the `OSError`, and the subagent's answer still reaches the caller. Tolerant reading is the job of `_load_journal`, and tolerant writing is part of `journaled`.